The tools `contact_windsor`, `get_windsor_login_url`, `get_subscription_url` and `get_current_user` come with the Claude marketplace plugin Windsor.ai for Paid Media, which covers Google Ads, Meta Ads, TikTok Ads, LinkedIn Ads, Microsoft Ads and Amazon Ads. Its tool list on claude.com also shows a group named around destinations, made up of `create_destination_task`, `get_destination_tasks`, `get_destination_setup_info` and `get_destinations`.